**Q: Which tau2-bench domain for a quick model comparison, and how long per model?**

Use `airline`. tau2-bench is the maintained repository of τ-bench, Sierra's benchmark in which an agent calls domain tools while talking to a simulated user. The τ-bench setup guide for Anthropic's Picking the Right Model workshop says that the `airline` domain is small enough to run a 20-task slice in roughly 5-10 minutes per model. The guide gives that size as the reason the domain makes a good stand-in eval for the workshop's sweep exercise, where an eval is run across models and inference parameters such as extended thinking and effort. The time estimate is per model and applies to the 20-task slice.